Drawing conclusions from legal sources and fetching those sources are separate jobs in one Claude marketplace plugin. The conclusions belong to the AI assistant that the user is working with. Retrieval of laws, regulations and rulings, along with the report on what they provide, falls to the connector that links the assistant to the Aptus.AI legal platform, which is named Aptus.AI - NextOS.